Signed in to both a personal and a work Google account, the maker of a tabletop-campaign writing tool opens the Claude Console and meets a Google prompt. He clicks through quickly without ticking anything. The Claude Console says it can't connect and asks him to try again.

The prompt is Google's consent screen, which can appear when someone opens the Claude Console for Claude Models on Google Cloud (Anthropic managed). Two choices on it matter:

1. Select the Google account used in the Google Cloud console, which for him is the work account.
2. If a checkbox labeled **See, create, edit, and delete your Anthropic-managed Claude Platform resources** appears, select it, then click **Continue**.

Skipping that checkbox produces the failure he saw. On the next attempt he selects it. His tool's API calls were never affected, since the screen applies only to the Claude Console.